Claude via AWS AI Factories brings Claude models into a customer's own data center, on infrastructure that AWS deploys and operates. When announcing it at AWS re:Invent, Anthropic said that AWS and Anthropic were bringing Claude models on premises for the first time. The offering addresses organizations that regulation and sovereignty rules require to keep their most sensitive data in their own data centers, where Claude had not been available until then.